# Pre-launch checklist: follow every piece of outside text through an async tools agent

Use this list before shipping an application built on async tools in the Claude Messages API. In that feature, a slow call gets a first `tool_result` with `status: "running"` and a late `tool_result` when the work ends. For each path that outside text can take, confirm the matching items.

**Text that arrives through a tool**

- [ ] It is handled as untrusted, whether it is a first result, a late result, or the output of a different tool while a call is running.
- [ ] It stays in a `tool_result` block. None of it is copied into the `system` prompt or a plain user `text` block.
- [ ] Your code adds the origin to the result, for example a line saying that the text is the body of an email from an outside sender.
- [ ] In third-party text, `<` becomes `&lt;` and `>` becomes `&gt;` before the text enters the result. Text that Claude has to see exactly, such as source code that it edits, is exempt from escaping.

**Text that your application relays in a `user` message**

- [ ] Your code states where it came from.
- [ ] It never forms a `user` message on its own.
- [ ] No risky step depends on how Claude interprets it.

**Text that could reach your approval records**

- [ ] Only the approver or the checking system writes the records that unlock a deploy, refund or payment.
- [ ] No code path fills those records from Claude's tool input, Claude's replies, or text that a tool passes along.

The handling, labeling and escaping items reduce the chance of a successful prompt injection without eliminating it, so the approval items are needed even when every other box is ticked.